The newer Claude tokenizer, which turns text into the tokens that are counted for billing, is used by Claude 4.7 and later models and by Claude Mythos Preview. It contributes to the improved performance of those models on a wide range of tasks. It also produces approximately 30% more tokens for the same text, with the exact increase depending on the content and the workload shape. Claude Sonnet 4.6 and earlier models use the previous tokenizer.